Ravi, a contractor finishing a tunnel setup for a small software firm, only has a terminal on a jump host. He needs one command that tells Anthropic which certificate authority to check the gateway's server certificate against.

A curl call to the Create Tunnel Certificate endpoint of the Claude API does it:

```bash
curl https://api.anthropic.com/v1/tunnels/$TUNNEL_ID/certificates \
    -H 'Content-Type: application/json' \
    -H 'anthropic-version: 2026-10-21' \
    -H 'anthropic-beta: mcp-tunnels-2026-06-22' \
    -H "Authorization: Bearer $ANTHROPIC_API_KEY" \
    -d '{
          "ca_certificate_pem": "ca_certificate_pem"
        }'
```

Ravi sets `TUNNEL_ID` to the tunnel's `tnl_...` ID and `ANTHROPIC_API_KEY` to his key. He replaces the placeholder value of `ca_certificate_pem` with the PEM text of exactly one public CA certificate, with no private-key material and no more than 8KB. The `anthropic-beta` line is required because the Tunnels API is in research preview, where it may change without a deprecation period. A tunnel holds at most two non-archived certificates.